**Project instructions when a repository has no CLAUDE.md**

A repository without CLAUDE.md can still give Claude Code project instructions. On v2.1.277 or later, Claude Code can load the project's AGENTS.md files, markdown instructions for AI coding agents, as a substitute. The **Project instructions** setting in `/config` can change this so that Claude reads both files or only `CLAUDE.md`. For the sessions in which Claude is unable to read `AGENTS.md`, import the file from a `CLAUDE.md`.